**Latency dashboard. Does the TypeScript Agent SDK report time to first token?**

Yes, on streaming partial messages. `SDKPartialAssistantMessage`, emitted only when `includePartialMessages` is true, has an optional numeric field `ttft_ms` that holds the time to first token in milliseconds. It is present only on `message_start` events, so the other stream events won't have it and your code should check before reading it.

```typescript
import { query } from "@anthropic-ai/claude-agent-sdk";

for await (const message of query({
  prompt: "Hello",
  options: { includePartialMessages: true },
})) {
  if (message.type === "stream_event" && message.ttft_ms !== undefined) {
    console.log(`First token after ${message.ttft_ms} ms`);
  }
}
```